Some instructions should follow a developer from one repository to the next instead of staying with a single project. Claude Code supports this across all of its file-based ways of instructing Claude, according to Anthropic's article on steering Claude Code from June 18, 2026. Each such method has a version that loads in every session no matter which repo is open, and the article calls this version the user-level counterpart.